**Q: We're a SolidWorks shop. Can we use the CAD variant generation in Claude for Manufacturing?**

No. The skill that generates CAD variants, `design-space-explore`, needs a live CAD connection: either Autodesk Fusion on the desktop or a CAD system connected through the plugin's `custom-connector` skill. It has no fallback. According to the plugin's README, no MCP (Model Context Protocol) server exists for SolidWorks, Creo, NX or Inventor, so a shop running one of those has no path to that one skill.

Its partner skill, `trade-study-report`, is unaffected. That skill reads a variant manifest, which a person can fill in by hand, so a SolidWorks shop can still use it.